Incoming clinic students need the handoff memos for the cases they inherit. In the legal-clinic plugin of Anthropic's claude-for-legal repository, reviewed `/semester-handoff` memos are stored one per case as `[case_id].md` inside `~/.claude/plugins/config/claude-for-legal/legal-clinic/handoffs/[semester]/`. When the next semester begins, this folder is read:

```
~/.claude/plugins/config/claude-for-legal/legal-clinic/handoffs/[most-recent-semester]/
```

Each new student is shown the memos matching their assigned cases. The onboarding skill that does the reading and surfacing is `/ramp`.